`sandbox.network.allowedDomains` is the Claude Code setting that lists the hosts Claude's shell commands can reach when Bash sandboxing is on. For Git over SSH, enter the Git host with no port, since an entry such as `github.com:443` excludes port 22. A Bitbucket Cloud remote that uses `ssh.bitbucket.org` needs its own entry, because `bitbucket.org` doesn't cover that host. If traffic passes through a corporate proxy, confirm that the proxy permits port 22 too. A value for GitHub plus such a Bitbucket remote:

```json
["github.com", "bitbucket.org", "ssh.bitbucket.org"]
```